Quality band is the name of the adoption gate that protects quality during an eval-driven cost-reduction search for a Claude-powered app. It is judged on the held-out score. A candidate prompt edit, effort cut or model swap passes when that score falls within a named band of the incumbent, the configuration currently in place. The band is stated before the run and cannot be picked after the results are known. The cost-margin and mechanism gates must pass as well.